Diego builds internal tools and wants a record of how each individual coding session ended, to attach to the ticket that prompted it. His prototype watches Prometheus for a counter to tick and guesses which session caused it.

In Claude Code self-hosted environments, in public beta on Team and Enterprise plans, the right tool for reporting a session's outcome is the `post-session` hook, not the runner's session lifecycle counters. Counters like `sessions_completed_total` and `sessions_failed_total` can be missed entirely on a one-shot environment (`--capacity 1`, default `--drain-grace-sec 0`), where the runner exits before most scrapes see the increment.

The hook has the `CLAUDE_RUNNER_EXIT_REASON` variable. Diego should know that it labels a release, a startup timeout, a server deassign, and an archive or delete that the poll noticed first as `interrupted`, whereas the counters record those events as `completed`.